The datapoint-finder skill, part of the Morningstar plugin for Claude, finds official Morningstar datapoint names. It does so using buckets organized by topic. The skill is meant for requests in which a user asks to find, browse or name a datapoint, and one example of such a request is "what's the datapoint for expense ratio".